**Q: Two things in Claude Code: limit the models people can choose, and kill extended thinking everywhere. Are these admin-only?**

Neither one is admin-only. Both keys have the scope `Any file`, which covers user (`~/.claude/settings.json`), project (`.claude/settings.json`), local (`.claude/settings.local.json`), and managed settings, meaning the ones your organization deploys.

For the model limit, use `availableModels`, which restricts which models users can pick. For thinking, use `alwaysThinkingEnabled`. Its name reads like a switch for turning thinking on, but it is the key that can turn extended thinking off for every Claude Code session. The two settings address separate needs, so set each one that you want.